**"Add to workspace" in the Claude Console**

"Add to workspace" is the button on the Claude Console Members page (platform.claude.com/settings/members) that puts a person into a Workspace, one of the collaborative spaces within an organization. After clicking it, you select three things: the Workspace, the organization member to add, and that person's Workspace role. Clicking "Add to workspace" again confirms the addition. It has a prerequisite: the person must first be added as a member of the Console organization.